Limiting an Enterprise Frontier Safeguards (EFS) bucket's roles to a single customer takes an explicit value in the CloudFormation deploy. This matters when a company offers Claude to its own customers and the bucket is for just one of them: without the value, the roles accept Anthropic's calls for the entire organization in `OrganizationId`, possibly including that company's other customers. The value is the customer's user profile ID, "uprof_" followed by 1 to 58 letters, digits and underscores, passed as `UserProfileId`. Do not deploy such a bucket with it empty.